The WIF reference for Claude Platform, where WIF stands for Workload Identity Federation, defines three things about credentials and configuration. First is the precedence order among credentials. Second is the schema of the profile configuration file. Third is the layout of the configuration directory. WIF itself is one of the platform's credential options, next to API keys and interactive OAuth login.